When the goal is to understand in depth what users need and what motivates them, Anthropic's Design plugin suggests a small study of 5-8 people that runs for 2-4 weeks. The method it matches to that goal is user interviews. These figures come from the research methods table in the plugin's user-research skill, which helps plan, conduct and synthesize user research.